**Design precedence in Claude Code artifacts**

Design precedence decides which instruction wins when Claude Code styles an artifact, the interactive page it publishes to claude.ai on Pro, Max, Ultra, Team, and Enterprise plans. There are three levels. Your prompt ranks highest. The project's design system, such as colors and fonts listed in CLAUDE.md or a theme file, ranks second. Claude's own choices of palette, typography, and layout rank last, below both of the others.